**`callTool` in the TypeScript MCP client**

`callTool` is the method of the Model Context Protocol (MCP) TypeScript client that runs a tool on the connected server. The "Build an MCP client" tutorial (MCP docs, 2026-07-28) calls it once for each `tool_use` block in Claude's response, passing the block's `name` as the tool name and the block's `input` as the arguments. The method also validates the result against the schema that the tool declared.

```typescript
const toolArgs = toolUse.input as { [x: string]: unknown } | undefined;
result = await this.mcp.callTool({
  name: toolUse.name,
  arguments: toolArgs,
});
```